**Is ZDR scoped per customer on Microsoft Foundry?**

*Mistaken assumption:* On the Claude API we separate approved end customers with a zero data retention (ZDR) workspace and a 30-day retention workspace. I expect ZDR in our Foundry subscription to be just as narrow, touching only customers Anthropic approved.

*Answer:* Don't assume that. On Microsoft Foundry, Amazon Bedrock, and Claude Models on Google Cloud (Google managed), ZDR can cover the whole account, project, or subscription. Because only approved end customers may get ZDR on Covered Models, ask your Anthropic account team how to send approved traffic on that platform. Reach them before accepting the Platform Zero Data Retention terms. For Foundry, also ask them to link your Foundry organization.